A marketing engineer sends an update meant to add one tool to her hosted agent, and afterwards the agent has only that tool. The others have vanished.

In Claude Managed Agents, the array fields `tools`, `mcp_servers` and `skills` are fully replaced on update. To add a tool she must send the complete list. Omitting an array preserves it, and `null` or `[]` clears it.

Other fields follow different rules. Omitted fields are preserved. Scalars are replaced; `system` and `description` can be cleared with `null`, while `model` and `name` are mandatory. `metadata` merges key by key, and setting a key to `null` deletes it. This update clears the description and removes one metadata key while leaving the tools untouched:

```json
{"description": null, "metadata": {"owner": null}}
```